**Q: We're on GCC High. From what I understand, the Claude Office add-in works out the government endpoints by itself and all we have to supply is our own app registration. Have I got that right?**

You have. At sign-in, the add-in detects the tenant's national cloud from the authority host that Office reports, then resolves the matching Microsoft Graph and Entra endpoints. Most sovereign tenants therefore need no cloud configuration in the manifest built by the claude-for-msft-365-install plugin. The required step for sovereign tenants (GCC-High, DoD and 21Vianet) is bringing your own Entra app through `graph_client_id`, since Anthropic's multi-tenant app exists only in the commercial cloud. DoD tenants are the exception on detection and must also set `graph_cloud=us-gov-dod`.